**Who hands out the work when reading and acting are separated**

Someone has to receive your message and divide the job once web access and write access belong to different agents. In Claude Managed Agents (beta), that coordinator needs none of the built-in tools. It only assigns one task to a web-reading agent (the fetcher) and another to an agent that changes files or records (the writer), then reads their replies. You connect the three by listing the fetcher and the writer under `predefined_agents` in the coordinator's `subagents`. This coordinator, the agent the session itself runs, is called the lead.